An API replies to a Claude Code cloud session as if it had received your key, yet the key is nowhere in the session's environment variables. That combination is what success looks like after you store a key on a cloud environment. To check for it, begin a session in the environment and have Claude make a call to the API, using `curl` for instance. Seeing that response confirms the network secret is working.